**A message-sending tool as the verbatim channel for Claude Sonnet 5.5**

A tool for sending the user a message lets Claude Sonnet 5.5 deliver exact text partway through a long turn. It fills a gap left by progress-update `thinking` blocks, which show users only a summary of the model's between-tool notes. Instruct the model to reserve the tool for content that must appear word for word, such as a code snippet or a question it needs answered. Declare it in the session's first request so that the `tools` list doesn't change later on.